**Wording for an immediate preservation obligation**

To put a custodian on notice at once, a hold letter can use this passage, where double braces mark the variables to be filled in:

```
PRESERVATION OBLIGATION:
Effective immediately, you must preserve all documents and electronically stored information (ESI) related to:
- Subject matter: {{hold_scope}}
- Date range: {{start_date}} to present
- Document types: {{document_types}}
```

The same letter is headed "PRIVILEGED AND CONFIDENTIAL" and "ATTORNEY-CLIENT COMMUNICATION", bars deleting, destroying, modifying or discarding potentially relevant materials, and requests acknowledgment by a set date. Other double-brace variables include `{{matter_name}}` and `{{custodian_name}}` in this letter, and `{{requester_name}}` and `{{response_deadline}}` in the data subject request example. Both examples belong to the `/legal-response` skill in Anthropic's Legal Productivity Plugin.